Claude Cowork and Unified Claude on Linux come with setup requirements of their own, beyond those of the Claude Desktop app (in beta on Linux). Before they can start, the machine needs about 25 GB of free disk space, which holds the workspace image, and at least 8 GB of RAM. While the workspace is running, it uses 4 GB. Cowork is available on paid plans: Pro, Max, Ultra, Team and Enterprise.